Priya, a platform engineer at a logistics company, has three Kubernetes clusters in her kubeconfig and has sent commands to the wrong one before. She is about to issue the key for Claude Code's self-hosted Agent Proxy, the proxy that self-hosted runners and their sessions use to reach Anthropic, and it will run in a pod.

Before she issues the key, she should settle where it goes. That means confirming three things: the cluster context, the namespace, and the name of the Secret that will hold the key. In the example Deployment, the namespace is `agent-proxy` and the Secret is `agent-proxy-key`. She should also check that `kubectl` reaches that namespace. Only after the destination is confirmed and reachable does she issue the key and place it in the Secret.